`mcp__none__none` is a plain name that matches no tool in Claude Desktop on third-party (3P). It belongs in a `disabledBuiltinTools` list that otherwise holds only object entries, the form that removes a web tool from one part of the app:

```json
[{ "tool": "WebSearch", "surfaces": ["claude"] }, "mcp__none__none"]
```

Without any plain name, a Claude Desktop version earlier than 19.9903.0 turns off every built-in tool. Since the placeholder matches nothing, including it changes nothing else.